A developer reading through the financial-analysis plugin in Anthropic's anthropics/financial-services repository is looking for advice on structuring a skill well and on producing the final distributable file. She opens ppt-template-creator and finds it says little about either. That is deliberate: ppt-template-creator covers PowerPoint-specific patterns, such as layouts and placeholder positions, and hands the general work to a separate skill named `skill-creator`. It relies on `skill-creator` in three places. First, for general skill-building best practices. Second, at step 3 of its workflow, to initialize the skill and set up its structure. Third, at step 7, to package the finished skill into a .skill file. For the generic questions she should consult `skill-creator`.